The founder of a small accounting software company keeps hearing that prospects ask chat assistants which tool to buy. She wants to know whether her company comes up, and if it does not, whose site gets the link.

The `ai-citation-tracker` skill in Atlan's "AEO Skills: AI Visibility Audit and Reports" plugin, available in the Claude marketplace, tracks this. It follows whether ChatGPT, Claude, Perplexity, Gemini and AI Overviews cite the user's site or name the user's brand, and it shows who they cite instead. The listing gives "are my pages cited in AI search" as the kind of question it is for. The founder therefore learns two things: whether her pages or brand name appear, and which other sites are cited in their place.